**`fallback_credit_token`: string form and object form**

`fallback_credit_token` in the beta Claude Messages API accepts either a bare string or an object. The object has a `token` string of 1 to 2048 characters, the same opaque value from a prior refusal's `stop_details`, and an optional `mode`. Using the object requires the header `anthropic-beta: fallback-credit-2026-07-01`; without it, the field takes the bare string only. A bare string and an object with no `mode` both select `strict`, so they are equivalent.

```json
{"fallback_credit_token": {"token": "<token>", "mode": "strict"}}
```